Printing the SDK version from the shell takes a single line, and the same line can show that both relevant packages import. For the `anthropic` Python SDK 1.x those packages are `anthropic` itself and `httpx2`, the HTTP library that replaced `httpx` in 1.x. In an environment where 1.x is not yet installed, this step does not apply. Otherwise, the value shown comes from `anthropic.__version__`:

```bash
python -c "import anthropic, httpx2; print(anthropic.__version__)"
```